**Q: Our repo has a `.mcp.json` with several MCP servers. Can I tell Claude Code up front which ones I accept, or accept the whole lot without being asked?**

Yes. Three Claude Code settings govern the servers listed in a project's `.mcp.json`:

- `enableAllProjectMcpServers` approves every server in project `.mcp.json` files without a prompt.
- `enabledMcpjsonServers` approves specific servers that you pick.
- `disabledMcpjsonServers` rejects specific servers.

Use the first when you want blanket approval, and the other two when you want to decide server by server. All three have the scope `Any file`, so they can go in `~/.claude/settings.json`, `.claude/settings.json`, `.claude/settings.local.json`, or the managed settings your organization deploys.